**New to Claude Code here. What sort of commands do people actually send to the background?**

Mostly things that take a while to finish or that keep running. In Claude Code, a backgrounded Bash command executes asynchronously while you continue prompting, and the commonly backgrounded ones fall into five groups:

- Build tools such as webpack, vite and make
- Package managers such as npm, yarn and pnpm
- Test runners such as jest and pytest
- Development servers
- Long-running processes such as docker and terraform

If a pytest run or a dev server would otherwise hold up your session, ask Claude Code to run it in the background, or press `Ctrl+B` on the running Bash command (twice in tmux).